**`rbac_groups().list` and `rbac_groups().delete` in the Anthropic Rust SDK**

`client.beta().organization().rbac_groups().list(RbacGroupListParams)` reads an organization's RBAC (role-based access control) groups in the Anthropic Rust SDK. It calls `GET /v1/organizations/rbac_groups` and returns `Page<BetaRbacGroup>`. On the same beta resource, `delete(RbacGroupDeleteParams)` removes a group by calling `DELETE /v1/organizations/rbac_groups/{rbac_group_id}`, and its awaited type is `BetaDeletedRbacGroup` rather than `BetaRbacGroup`.

```rust
// params: RbacGroupListParams
let groups = client
    .beta()
    .organization()
    .rbac_groups()
    .list(params)
    .await; // Page<BetaRbacGroup>
```